A print shop quotes jobs using its own pricing rules, an internal scheduling API and years of customer order data. The developer wants Claude to produce quotes in a chat.

User-defined client tools are the Claude API approach for custom business logic, internal APIs and proprietary data. The developer writes the schema, and the application handles both execution and the agentic loop, which is the repeated exchange that carries tool results back to Claude:

1. Send a request with the `tools` array and the user message.
2. Claude responds with `stop_reason: "tool_use"` and one or more `tool_use` blocks.
3. Run each tool and format the outputs as `tool_result` blocks.
4. Send the original messages, Claude's response, and a user message with those blocks.
5. Repeat while `stop_reason` is `"tool_use"`.